A designer for a yoga collective finds that the embedded Zoom class looks fine on a laptop but does not fit well on a phone, where the browser's own bars take up part of the screen.

For mobile-responsive embedding, the "Web SDK Embedding" guide in the Zoom plugin, a partner-built Claude plugin in Anthropic's knowledge-work-plugins repository, wraps the iframe in a `div` with class `zoom-container`:

```css
.zoom-container {
  position: relative;
  width: 100%;
  max-width: 1280px;
  margin: 0 auto;
}

.zoom-container iframe {
  width: 100%;
  height: 100vh;
  max-height: 720px;
  border: none;
}

@media (max-width: 768px) {
  .zoom-container iframe {
    height: calc(100vh - 60px);
  }
}
```

The container is centered and stops at 1280px wide. The iframe takes 100% width and 100vh height, capped at 720px. On screens up to 768px wide, its height becomes `calc(100vh - 60px)` to account for mobile browser chrome.